**Text that precedes a `wait` call**

The `wait` call is how Claude waits for a slow tool's result when an application uses async tools on the Claude API. On models that support async tools, text that Claude writes before that call doesn't always reach the application as a `text` block. A tool loop that shows Claude's words to the user therefore can't count on finding such a block in a response that calls `wait`.